**Our Slack thread went quiet a while ago. If I send Claude a comment on the page Claude Tag built from it, does it go anywhere, and where would I see the answer?**

It does go somewhere. For a page that Claude Tag published from a channel or a thread in a channel, a comment sent to Claude (with **Send to Claude** or an `@claude` mention) reaches the Claude session behind the Slack thread that published the page. That holds even if the thread has been quiet for a while.

Look for the response in two places. Claude answers in the comment thread on the page, in the Slack thread, or in both. Should the comment go unanswered, ask in the Slack thread instead.